Dev, a product manager at a market research firm, has two wishes. He wants to run all of his team's agents from a chat window, and he wants to let a partner's agent platform use just the research agent. Can one server do both?

The README of the TypeScript MCP server for Claude Managed Agents (`managed-agents/mcp-server-typescript` in anthropics/claude-quickstarts) separates the two jobs. That quickstart has the "remote-control" shape: it drives every agent the server's credentials can reach through the raw session primitives. It suits Dev's first wish, operating his own workspace from a chat window.

For the partner, the README says to build the other common shape. That design publishes one agent as a purpose-built tool, such as `ask_research_specialist`, with per-caller keys and a continuation token for turns that outlast the client's timeout. It is the one for handing a single agent to other agent platforms.